"Live text just flashes by, so nothing is kept, right?" A developer of a trivia-question generator on Claude Managed Agents is writing the project's architecture notes and has pencilled in that conversations vanish when the stream closes.

The note needs correcting. Managed Agents sessions are stateful resources, and their transcripts persist until you delete them. Closing a stream connection is not a deletion, so removing old trivia sessions is a step that the app has to take itself.

The same statefulness shows in the data-retention status of event deltas, the beta feature that previews an agent's response text while the model generates it. Event deltas are not eligible for Zero Data Retention (ZDR). There is one exception: self-hosted Managed Agents under Legacy ZDR. An accurate entry in the notes lists all three points: transcripts stay until deleted, the feature is not ZDR-eligible, and the self-hosted Legacy ZDR case is excepted.